"Full computer access" is a permission level in Claude's "Install as app" feature, which turns artifacts into Mac and Windows apps. At this level, apps can ask to run programs and to read, change, or delete the user's files without asking each time. Users can give full access only to apps they made or, on Team and Enterprise, to apps made by people in their organization. Anthropic doesn't review apps before they are installed, so it advises giving full access only to apps the user trusts.